**Q: I keep seeing that an MCP server exposes "three things." What are they, and what actually separates them?**

A server built on the Model Context Protocol (MCP) has three core primitives: tools, resources and prompts. What separates them is who is in control, because each one answers to a different part of the application stack.

- **Tools** are controlled by Claude, the model.
- **Resources** are controlled by your application.
- **Prompts** are controlled by the user.

When you come across a capability on an MCP server, ask who decides when it gets used. If Claude makes that call, it is a tool. If your app's code makes it, you are looking at a resource. If a person triggers it, it is a prompt.